Editors at a cookbook producer complain that the internal catalog marks recipe drafts as "removed" although they can still open them in Claude. The catalog stores file IDs from Claude's Compliance API and treats any 404 as a deletion.

That rule fails for the new projects experience. There, a file ID from before the file's last save usually returns 404 while the file remains, so an editor saving a draft can leave the catalog holding an outdated ID. Projects carry a similar caveat: the API doesn't return every project in the new projects experience, so a 404 doesn't prove that the project or its files are gone.

The developer changes the label for these items to "unconfirmed" and stops purging their catalog entries on a 404 alone. Elsewhere, a 404 naming a previously known resource usually does mean the content is gone.